**I'm a student on Claude's Free plan. A classmate told me I have to pay for Claude Science just to look at a protein in 3D. True?**

Your classmate is mistaken about viewing. You can look at a protein's `.pdb` or `.cif` file in 3D in Claude without adding Claude Science, including on the Free plan. On a computer, select the file in your chat.

Going further is what requires payment: to comment on the structure or convert it, you need to add Claude Science on a paid plan. Organization accounts have two more conditions. Team and Enterprise plans need **Artifacts** turned on, and in some organizations attached files open as text.